When several companies want to prototype an optional Model Context Protocol capability together before a formal proposal exists, they need neutral governance, clear anti-trust protection and IP clarity. The MCP proposal SEP-2133, created 2025-01-21 and given Final status, answered this with the experimental extension: a way for Working Groups (WGs) and Interest Groups (IGs) to explore and test extension ideas ahead of SEP submission. Such extensions are maintained inside the MCP organization but are not yet officially accepted.